**Allowed websites**, on the Advanced tab of Claude Tag's Gong connect form, is where the company-specific Gong API base URL is entered. The field is preset to `api.gong.io`, but Gong assigns every company its own base URL, such as `us-46459.api.gong.io`. Copy yours in Gong from **Company Settings > Ecosystem > API**, switch to the Advanced tab, and enter it there.